Prompt caching, tool search, programmatic tool calling, compaction and the advisor strategy are the five capabilities covered in the Code with Claude session "Getting more out of the Claude Platform". Anthropic's description treats them as a group and closes with this sentence about them: "Together, they're a set of patterns you can apply to your agents today to get more from every token."